Kling 3 Pro's live facts in the QuickDesign CLI (@quickdesign/cli) are checked with two commands that the QuickDesign skill provides. The first returns the cost of the model at a given duration, here 5 seconds through `-d 5`. The second lists the video models and uses `jq` to pick out the entry whose slug is `kling-3-pro`.

```bash
quickdesign cost kling-3-pro -d 5
quickdesign video models | jq '.data[] | select(.slug=="kling-3-pro")'
```